# How to handle an unclear result in the single-agent-loop skill

The single-agent-loop skill, in Anthropic's single-agent-loop-kit repository, moves a multi-agent system toward one agent loop and scores each change as a new variant (a named eval run). Sometimes `compare.py` reports that a change scores worse while also noting that the task changed in a single rep, meaning one repetition, and may be noise. When that task is off the changed path and its trace shows no cause, the skill tells Claude not to recommend keep, fix or revert. Claude proposes more reps at the check-in, as a paid run with its size and estimate.

1. **Pick the tasks.** Take every task whose score changed in a single rep, plus every task the change should not touch whose route changed. Four more reps of each is described as a reasonable start. The size of each side comes from:

```text
estimate.py <flow dir> <variant> --only <ids> --reps 4
```

2. **Name paired variants.** Run both the last kept variant and the new one under new names that match, such as `baseline-rerun-v1` and `v1-rerun`. Do not add reps to a variant that was already compared. The exception is a task that only has a harness error, which is filled in within its own variant.
3. **Run the old side on old code.** Use `git worktree add` to check out the commit the last kept variant was scored on, run the eval in that second copy, and send its output to the same results folder. Record each rerun's commit, then remove the copy.
4. **Report.** Compare the two rerun variants, give each task's result over all reps on each side including the first run, and check in again with keep, fix or revert. State how many reps the answer rests on, since more reps make a small effect less likely but not impossible.